**Character limits and validation in the MCP Registry**

Character limits and validation form one of the spam prevention mechanisms of the MCP Registry, the official metadata repository for publicly accessible Model Context Protocol (MCP) servers, currently in preview. The mechanism applies to free-form fields, which have strict character limits and regex validation, meaning checks against regular expression patterns. Its purpose is to prevent abuse. It works alongside namespace authentication requirements and manual takedown by the registry maintainers.